**A "(2)" appears after the session name**

Rafael, a technical writer, sent his Claude Code conversation called `my-session` off to run unattended. In his list of running jobs he now sees both `my-session` and `my-session (2)`, and he wonders which is which.

The list is agent view, the research preview screen opened with `claude agents`. When a conversation moves to the background, for example with `/bg`, and a different background session on the list already has its name, Claude Code numbers the new row's name. The existing row's name is left alone. So `my-session (2)` is the conversation Rafael just moved, and `my-session` is the older one. To give the new row a clearer label, he selects it in agent view, presses `Ctrl+R`, and enters a name such as `api-guide-rewrite`.